A company that resells Claude inside a penetration-testing dashboard gives a customer an enrollment link. The dashboard then shows a spinner, waiting for the customer to bounce back or for some callback from Anthropic. Neither arrives.

This is how Anthropic's Verification Portal works. An enrollment link lets an end customer connect their user profile, the Claude Platform record that separates their traffic from the platform's other traffic, to their own Anthropic organization. Once they have linked it, the portal keeps them there and doesn't redirect them to the product. Anthropic also sends the platform no notice that the link was made.

The dashboard should drop the spinner and put an instruction in its own interface, next to the button that creates the link. For example: "Come back to this page when you have finished in the Verification Portal."